A developer inherits a long-running webinar integration at an insurance brokerage. It has started failing with a message about a token being outside a tolerance range, and a newer app she built has never shown it. She wants to know why.

The Zoom plugin, a partner-built Claude plugin for Zoom integrations, explains OAuth error 4740, "The token ID is out of the token tolerance range." in its error reference. The error means the maximum number of times a refresh token is allowed to be used has been surpassed. A refresh token is the token an app uses to renew access. Tolerance errors happen with version 7 tokens; version 8 and later tokens do not use the tolerance mechanism.

The listed fix is to contact Zoom for assistance with reconfiguring the tolerance range.